The in-memory conversation held by Anthropic's SDK thread helper (`client.beta.messages.thread(...)` in Python and TypeScript) exists for recovery. Message threads, a beta feature of the Claude Messages API, keep a conversation on the server on a best-effort basis. When a turn fails with `thread_not_found`, `thread_already_continued` or `thread_continue_in_flight`, the helper replays once, meaning it sends the full conversation again from memory. That copy ends with the process, so an application whose conversation must last longer stores the messages itself.